**Q: I added a new required input to a Claude for Legal skill. That's a small change, so a patch bump should cover it, right?**

No, a new required input calls for a minor bump. The contributing guide for anthropics/claude-for-legal tells contributors to bump the plugin version on a material change and distinguishes two cases:

- Patch bumps are for behavior additions.
- Minor bumps are for new skills or new required inputs.

Under that scheme, adding a behavior to an existing skill takes a patch bump, while shipping a new skill or requiring an input that wasn't required before takes a minor bump. The version being changed is the plugin's.